Before approving an add-on for her team, a security reviewer asks whether installing it could run code that the package author attached to the install step. For Claude Code plugins installed from an npm source, version 2.1.275 changed the answer. These plugins are now fetched with this command:

```bash
npm pack --ignore-scripts
```

They are also integrity-verified. The result is that a package's install scripts no longer run when Claude Code installs the plugin. The change covers plugins from an npm source specifically. It matters to plugin authors too: one who publishes to npm cannot count on an install script being executed under Claude Code 2.1.275.